`/client-comms-log`, a skill in the legal-clinic plugin of Anthropic's anthropics/claude-for-legal repository, connects to two other skills of the plugin. When a logged communication establishes a deadline, the skill tells Claude to offer this command:

```
/legal-clinic:deadlines --add
```

It also tells Claude to route to `/legal-clinic:semester-handoff` when relevant, doing so through the `--summary` mode, which condenses a case's log into one paragraph.